**Shortcut in Claude for finding deals and writing up the committee memo?**

Anthropic's financial services plugins for Claude include a Skill, or packaged workflow, for each of those jobs:

```
/source [criteria]
/ic-memo [project name]
```

`/source` sources deals based on the criteria you put after the command. `/ic-memo` drafts an investment committee memo, and its input is a project name. Both become usable after you add the plugins from the Financial Services marketplace, beginning with the core financial analysis plugin. Type "/" or click the "+" button in your session to invoke a Skill manually; Skills are also applied when relevant. Qualified professionals should review AI-generated financial analysis before it goes into a decision.